A company building an internal tool may want only its own organization's members to sign in with Claude, a feature now in beta. The authorization request alone won't ask for an organization: when it has no `connection_type` and sticks to `openid`, `email`, `profile` and `offline_access`, the approval page shows no organization choice. The members-only limit is available all the same, and it comes from the app's settings, specifically the one named **Who can link**.